**`error` and `error_code` for a plugin with several faults**

`error` and `error_code` sit side by side on each `plugin_errors` entry of a marketplace validation report, returned by the Plugins API for Claude Enterprise organizations:

```json
{
  "name": "deploy-helper",
  "error": "The plugin has a top-level bin/ directory.",
  "error_code": "marketplace_sync_bin_directory_not_allowed"
}
```

This entry describes a single problem. When a plugin has more than one, the two fields diverge: `error_code` holds the code of the first problem alone, and `error` holds the messages of all the problems joined together.